A front-end developer at a small travel magazine spends most of her week in the company's content platform, which is Sanity. She wants Claude to work with that platform and would like to know whether a ready-made package exists before she assembles the pieces herself.

The Sanity plugin, listed in the Claude plugin marketplace on claude.com, is that package. It is an integration with the Sanity content platform, and it bundles three kinds of component: an MCP server, agent skills and slash commands. Because all three come in one plugin, she does not have to look for each separately.

She can find the listing at https://claude.com/marketplace/plugins/sanity. The page offers an install option and a "View source" link to the plugin's source, so she can read what it contains before installing it.